Internal usage of Devin tripled after Cognition's team connected a new Claude model to the AI software engineer. Earlier models had not reliably chained tools or held on to a task with several steps, and this was the first that could. Silas Alberti, whose team at Cognition trains and tests the models behind Devin, traced this first real jump to late 2024 and to Claude 3.6 Sonnet.